**Q: I've always heard quality over quantity, so I planned about ten carefully polished test questions for my Claude app. Good plan?**

The Claude Cookbook recipe "Building evals" (March 3, 2024) advises the opposite trade-off for evals, the test sets used to measure Claude's performance on a task. In general, prefer a higher volume of lower-quality questions over a very low volume of high-quality ones. Ten polished questions is small next to the sizes that the recipe calls realistic: dozens, hundreds or even thousands.

Two other suggestions from the recipe make a larger set practical. If you have no dataset, consider using Claude to generate your questions. For scoring, design the eval so that it can be graded quickly and cheaply, with code or with Claude as the grader, because you pay the grading cost on every re-run.